**Do I keep the workspace in the base URL when calling Safety Cases from Google Cloud?**

*We run Claude Models on Google Cloud (Anthropic managed), and a sister team uses AWS.*

Drop it. On Claude Models on Google Cloud (Anthropic managed), you call the Safety Cases API or read the Compliance API's Activity Feed with the platform's credentials and its base URL without the workspace.

Your sister team follows a similar pattern. A Claude Platform on AWS organization uses that platform's base URL and credentials for the same two tasks.

Neither team creates a Compliance Access Key or an Admin API key for this. Those keys, sent in `x-api-key` to `https://api.anthropic.com`, are the route for organizations that hold them.